**When a disk may survive a Claude Code runner restart**

An operator may be tempted to keep the same filesystem when a runner restarts in a Claude Code self-hosted environment (public beta on Team and Enterprise plans). The hardening rule is to give the restarted runner a fresh one, and under no circumstances to pass a filesystem from one owner to another. The only arrangement in which reuse between restarts is intended is called the pre-warmed checkout setup.